`roles/claude.admin` is the Google Cloud role needed for usage and cost reporting on Claude Models on Google Cloud (Anthropic managed). No other predefined role grants the permissions for the usage and cost analytics endpoints (beta) or for the legacy usage report, `GET /v1/organizations/usage_report/messages`. Calls go to the organization-level base URL and authenticate with Google Cloud credentials. A legacy cost report doesn't exist on this platform.